The AI Fluency Index (Anthropic, February 2026) included a check on its screener, the filter that removed greetings, single-word exchanges, test messages, and pure chitchat from the Claude.ai sample. A manual review of 200 screened-out chats indicated that chats of this nature did not qualify for any AI fluency indicators. On that basis, Anthropic said it was confident that the screener did not influence the relative rankings of the behaviors observed.